**Console Admin duties in connector sign-up**

Console Admin, the Admin role in a Claude Console organization, is needed to set up sign-up with Claude from a connector (beta). Testing and review add a condition: a Console Admin must manage the connector's listing on claude.ai using the same Claude account. Alongside the role, the developer needs a homepage, and it has to sit on a domain that the developer can prove they control.